# How to approve one specific install command with `--accept-command`

Some Claude Code marketplace entries declare a command that runs when a plugin is installed. The `--accept-command` flag of `claude plugin install` approves exactly the command you reviewed. It needs Claude Code v2.1.271 or later and can't be combined with `-y`.

**1. Run the install with `--json` and keep the last line.**

```bash
claude plugin install formatter@my-marketplace --json | tail -n 1
```

Claude Code prints the marketplace's command before the result, which is why only the last line is kept. That line is one JSON object that always holds `command`, `outcome` and `message`. Because stdout is piped and neither `-y` nor `--accept-command` was passed, the install is refused and the command is only displayed.

**2. Read `shownCommand`.** When a command was displayed and not run, `outcome` is `failed` and the result includes a `shownCommand` object. Its fields include the command as displayed, the plugin it belongs to, and the command's `sha256`. Review the command.

**3. Re-run with the hash.**

```bash
claude plugin install formatter@my-marketplace --accept-command <sha256> --json
```

Do this from your own terminal. Inside a Claude Code session the flag has no effect.

**4. Check whether the hash was accepted.** The `sha256` approves one combination of command, plugin and marketplace catalog. When any of the three has changed since step 1, Claude Code declines the hash and displays the command again. That includes a change fetched by the marketplace refresh of the very run in step 3.

A value of `false` in `shownCommand.acceptCommandMatched` means that the hash you passed doesn't match the command now on display. Review that command first, then repeat step 3 with its `sha256`.